**Making a sandboxed client use the customer's profile**

After a `user_oauth` profile exists at `configs/customer.json` and the customer's access token is in `credentials/customer.json`, the client in the sandbox still has to be told where to look. It needs two values: the configuration directory that contains those folders, and the profile name `customer`. For Linked billing in the Claude Platform OAuth beta, the directory goes in the `ANTHROPIC_CONFIG_DIR` environment variable and the name goes in `ANTHROPIC_PROFILE`.